A hobbyist on a subscription plan asked for one small test fix and saw her usage move more than she expected. She never sees per-token prices and wonders whether they matter to her at all.

They do. Lydia Hallie's August 14, 2026 article says subscribers don't see the prices directly, but the same requests draw down their limits.

After each tool call, Claude Code appends the result and resends the entire conversation. In Hallie's example, "fix the failing test in utils.test.ts" takes five requests, covering two Read calls, an Edit and `npm test`. A typical turn has tens of thousands of tokens going in and a few hundred coming out.

The per-turn bill has three parts: cache reads on the history, which the server loads from stored state, full input price on whatever is new, and output price on the response.